A campground reservation site filters visitors by IP address. Its developer would like to admit sessions in which Claude browses the site on a camper's behalf, so she pasted Anthropic's general outbound ranges into the filter once and moved on.

Claude's hosted browser has its own published address list. Anthropic keeps it under the `Claude-Agent` entry at this location:

```text
https://claude.com/.well-known/sail
```

Use the addresses in that entry for the filter rule instead of assuming the general ranges apply. They can change over time, so a one-time paste may go out of date, and the developer should re-read the entry and update the rule. Anthropic's support site also has an article explaining how Anthropic-hosted browsers identify themselves when they browse the web for a user.